Tool features on the beta path of the Claude API need their definitions included in the request. The advisor tool is one example: in the Anthropic C# SDK it is a beta feature with the class `BetaAdvisorTool20260301`. A call to `client.Beta.Messages.Create` accepts such definitions through the request's `Tools` property, built as an array of type `BetaToolUnion[]`.

```csharp
Tools = new BetaToolUnion[] { new BetaSomeTool { ... } },
```

`BetaSomeTool` is only a stand-in name, so substitute the class of the tool actually in use and fill in its fields before compiling.